**`CLAUDE_CODE_FORK_SUBAGENT`**

`CLAUDE_CODE_FORK_SUBAGENT` is an environment variable read by Claude Code, Anthropic's agentic coding tool for the terminal. Setting it to `1` turns on forked subagents in external builds. Anthropic's changelog lists this option under version 2.1.117, the release in which forked subagents could first be enabled on external builds this way.

```
CLAUDE_CODE_FORK_SUBAGENT=1
```